Papermark's plugin for Claude includes four tools with "analytics" in their names: `get_dataroom_analytics`, `get_document_analytics`, `get_link_analytics` and `get_view_analytics`. It also has a tool named `get_visitor`. The plugin's Claude marketplace listing says users can review page-level analytics to see what buyers and investors are reading. A data room is Papermark's secure workspace for deal documents.